**Q: I keep mixing up which ID goes first in the Python memory methods. Store or memory? It seems to flip on me.**

It does flip, and the pattern is simple. In the Python SDK for Claude Managed Agents memory stores (beta), `create()` takes the memory store's ID as its first argument. The methods that act on an existing memory, `retrieve()`, `update()` and `delete()`, take the memory's ID first and the store as the `memory_store_id` keyword:

```python
mem = client.beta.memory_stores.memories.create(
    store.id,
    path="/preferences/formatting.md",
    content="Always use tabs, not spaces.",
)

client.beta.memory_stores.memories.delete(
    mem.id,
    memory_store_id=store.id,
)
```

In that snippet `store` is your memory store. For reads and edits, follow the second shape: `retrieve(mem.id, memory_store_id=store.id)` and `update(mem.id, memory_store_id=store.id, ...)`.